Which publishing process applies when one Claude Console OAuth app both signs users in and offers Linked billing? The testing and publishing steps come from Linked billing, in place of the standard route for a sign-in app. That switch doesn't cancel the sign-in rules: they still govern the app because it uses Sign in with Claude, which is currently a beta service.